**"Preserved thinking": is that just a cache of Claude's reasoning on Anthropic's side?**

It's better understood as a rule about the blocks your own code sends back. Claude can build on earlier reasoning when you return its thinking blocks on later turns. On models that run the prefix check, such as Claude Opus 5.5 or Claude Sonnet 5.6, preserved thinking settles whether each returned block can be used. Three ties matter. First, the content ahead of the block: `system`, `tools` and all earlier messages, which the prefix check verifies are unchanged. Second, the model, since each model reads only some other models' blocks. Third, the account, which applies to blocks from some models only, for example Claude Haiku 5.5.